**`TMPDIR` in `egress-check.sh`**

`TMPDIR`, set to `/tmp` in the egress check script for self-hosted Claude Code runners behind the self-hosted Agent Proxy (public beta), is where the script makes a temporary folder for a copy of `ping`. A copy has no file capabilities, so it can start without privileges.

```bash
export TMPDIR=/tmp
tmp=$(mktemp -d) && trap 'rm -rf "$tmp"' EXIT && cp "$(command -v ping)" "$tmp/ping" && "$tmp/ping" -V >/dev/null ||
  { echo 'Set TMPDIR to a folder where a copy of ping can run' >&2; exit 2; }
```

If the copy cannot run there, the script stops with status 2.